A dishwasher manufacturer runs a support chat in which customers ask Claude about error lights and filters. Devon, the developer, encodes the long product manual as base64 and includes it with every question. The manual is identical each time, and he worries about how large the requests have become.

His app is a good fit for the Files API, the part of the Claude API that stores files. It suits any app that sends the same file in many requests while only the question changes, such as a product manual or an employee handbook PDF. Devon uploads the manual once and then sends its short file ID instead. Each request stays small, so it reaches the API faster and stays under the API's limit on request size.

One thing stays the same: the manual still counts as input tokens in every request.